**Design note: labelling reads, changes and intentions from the Claude Compliance API**

An internal viewer for the Claude Compliance API activity feed (`GET /v1/compliance/activities`) needs a short label on each row. Labelling every row "change" would be wrong, because the feed's activity types do not all describe a modification. This note proposes three labels and shows how sample types map to them.

**Read.** Some activities record that information about members was looked at. `org_users_listed` is written when organization users were listed. `org_user_viewed` is written when a single organization user was viewed, and its `user_id` carries the tagged ID of the viewed user. The viewer shows that ID on `org_user_viewed` rows and leaves the subject column empty for listings.

**Change.** `org_work_across_apps_disabled` belongs here: the organization's "Let Claude work across apps" setting was turned off. The object, named OrgWorkAcrossAppsDisabled, has optional `previous_value` and `current_value` booleans that can be null, so the row's text comes from the type and not from those values.

**Intention.** An `org_user_invite_sent` row shows an invite going out to `invited_email`, and its `invited_role` and `invited_rbac_group_ids` describe what the person will get on joining. The viewer therefore words them in the future tense. Groups are displayed as granted only from an `org_user_invite_accepted` row, whose `rbac_group_ids` were confirmed by the group service. That field is absent for invites without groups and for rows written before it was recorded, in which case the viewer displays "not recorded".